**Reader's guide: finding an answer in a `/pre-meeting` prep document**

In Anthropic's Claude for Financial Advisors plugin, `/pre-meeting` assembles a document for a client review. The plugin's fictional Miller sample shows the order. An Executive Summary comes first and a Data Note second, and then the numbering starts: 1. Client Snapshot, 2. Relationship Signals, 3. Since We Last Met, 4. Portfolio Review, 5. Planning Opportunities, with further numbered parts after those.

For investment questions, the place to look is Portfolio Review.

- **To see returns,** read the performance table. It gives quarter-to-date (QTD) and year-to-date (YTD) results net of fees, as the platform reports them, next to a blended benchmark. The illustrative portfolio trails by 0.3% QTD and 0.4% YTD.
- **To see distance from target,** read the drift table, which sets target against actual weight for equities, fixed income and cash.
- **To see cash and money movement,** read the line below it. The sample shows $110K in cash and no large flows in the quarter.
- **To see how holdings lean,** read the current-positioning summary. The sample's equity sleeve is roughly 80/20 domestic to international, against the model's 70/30.
- **To know which system to check a number against,** go by data type. According to the demo, a real client's performance, drift and flows are pulled from the portfolio platform, which may be Orion Connect, Addepar or Envestnet/Tamarac. Holdings, balances and flows can also come from the custodian, Schwab.